**`POST /v1/organizations/spend_limits` in the Claude Enterprise Admin API**

`POST /v1/organizations/spend_limits` writes a per-user spend limit override, a cap on one member's usage credit spending that takes the place of the inherited limit. The operation is an upsert, so if the user already has an override, the new value overwrites it in place. The response is the SpendLimit object that was written. Calls need an Admin API key with the `write:spend_limits` scope. The Claude Enterprise Admin API is a public beta available to organizations on Enterprise plans with usage credits enabled.